**Q: I figured the MCP Registry works like npm, so I upload my server's build there and people download it from the registry. Where do I upload the files?**

There is nowhere to upload them, because the MCP Registry (currently in preview) stores metadata only and never the artifacts themselves. Your Model Context Protocol server's code has to live somewhere else.

For a package-based server, that fixes the order of operations. First publish the package itself; for a TypeScript server, that means publishing it to npm. Only after the package is out do you publish the server to the MCP Registry with the `mcp-publisher` CLI. The registry entry describes the package, and the registry checks that the underlying package matches that metadata.